An investment banking intern's company lookup comes back empty, and he doesn't know whether to give up or try another way. The S&P Global plugin's funding-digest skill, in the anthropics/financial-services repository, sets an order of fallbacks in its sector seed reference, `sector-seeds.md`. The fallbacks exist because some brand names differ from S&P Global's legal entity names.

When a brand name returns empty results from `get_info_from_identifiers`, the first step is to retry with the legal name. If that also fails, the company may not be indexed yet. The last resort is to use the `company_id` directly as the identifier. For Character.ai, the sequence runs from the brand name to the legal name Character Technologies, Inc., and finally to the `company_id` C_1829047235.